Half of the threads in a speechwriting studio's archive were drafted on Claude Fable 5.2 and half on Claude Opus 5.5. The developer is weighing Claude Opus 5.6 against Claude Sonnet 5.6 for future revisions and wants past reasoning to remain usable.

A model uses a replayed thinking block, which holds that reasoning, only if it reads blocks from the producing model. Both candidates read blocks from Claude Opus 5.5, Claude Sonnet 5.5, Claude Haiku 5.5, Claude Opus 5 and earlier Opus, Sonnet and Haiku models. Claude Opus 5.6 reads more: it also takes Claude Fable 5.2's, Claude Mythos 5.2's and Claude Sonnet 5.6's.

Either model suits the Claude Opus 5.5 half. For the Claude Fable 5.2 half, only Claude Opus 5.6 of the two keeps the reasoning, while Claude Sonnet 5.6 answers without it. This behavior has not yet been observed directly on the 5.6 models.